**Which Python libraries does the Excel demo agent rely on?**

*I assumed the Excel agent in Anthropic's claude-agent-sdk-demos repo does everything with pandas, since that's what I always reach for. Is that right, and where are the packages installed?*

Not quite: pandas is only one of two packages. The Excel agent in `excel-demo/agent` of anthropics/claude-agent-sdk-demos has a Python virtual environment in `.venv`, and it contains both `openpyxl` and `pandas`. They have different jobs. `openpyxl` is for creating and editing Excel files with formulas and formatting, while `pandas` is for data analysis and manipulation.